**Q: I'm a new paralegal and about to ask the commercial-legal plugin what changed in a contract over time. What will the report look like?**

That request runs Mode 1, the summary of all changes, in the amendment-history skill from Anthropic's claude-for-legal repository. Its template begins with a title and three header lines:

```markdown
# Amendment History: [Counterparty] — [Agreement type]

**Base agreement:** [date]
**Amendments:** [N] ([date of first] → [date of last])
**Last amended:** [date]
```

So the top gives you the base agreement date, the number and date range of amendments, and the last-amended date. Three parts follow: "What changed — chronological", with one entry per amendment; a "Net current state" table; and "Watch items", which flags inconsistencies.